Anthropic's aggregate Claude Code data for March to September 2026 measured how much context each request carries, meaning the input that Claude reads before it responds. Context per request grew 2.6x over that period. The ratio of input tokens to output tokens also shifted, moving from 189:1 to 324:1. Anthropic included both figures in its article on the cost of running Claude Opus 5.5 in long coding sessions.